**Storing chat history: does tool output belong on Claude's side of the transcript?**

*I figured that since Claude asked for the tool, its output counts as part of Claude's turn, so I've been saving it under `assistant`.*

It belongs on your side. In the Claude API, a message carries an array of blocks of types such as `text`, `image`, `tool_use` and `tool_result`, and who produced a block decides where it goes. An `assistant` message holds AI-generated content, including the `tool_use` blocks with which Claude requests a tool. A `user` message holds client content, including the `tool_result` blocks that report what your tool returned.

Within that `user` message, place the `tool_result` blocks first in the array; text placed before them causes a 400 error.